Kofi knows that Claude Code put his plugin's options and secrets aside when his employer replaced a plugin marketplace with one of the same name. He tries to get them back with `claude plugin restore-set-aside formatter` and sees a reply of this form:

```text
No options or secrets are set aside for <plugin>.
```

The message doesn't mean that the values are gone. `claude plugin restore-set-aside`, in Claude Code v2.1.321 or later, needs the plugin's full `name@marketplace` id, and a bare `name` matches nothing. The id to copy is in a note that `claude plugin list` prints when run without `--json`:

```bash
claude plugin list
claude plugin restore-set-aside formatter@my-marketplace
```

Before running the second line, Kofi should know that restoring lets any plugin installed under that id read the values, including one from the replacement marketplace.